Once the fault in your AI security server is repaired, a tripped Inference hooks circuit breaker can be cleared directly by an Owner or Primary owner of the Claude Enterprise organization. The order matters: the server gets fixed before the reset, because sustained failures attributable to it are what trip the breaker. On the Inference hooks settings page in claude.ai, the action that resets the breaker is turning **Enforce verdicts** on again.